Collecting one credential from each department has worn out Luis, a tenant administrator for Claude for Government. He wants a single credential that feeds admin events from all of the tenant's organizations into the central log platform.

Luis needs a tenant-level key for the Compliance API, the read-only audit event endpoint in Claude for Government. It is created in the tenant admin portal, which only tenant administrators can open:

1. Go to **Settings > Admin API keys**.
2. Select **Compliance activity feed** under **This key can read**.
3. Enter a name.
4. Click **Create key**.
5. Copy the key before clicking **Done**, because it is shown only once.

If his portal shows **Settings > Compliance API keys** instead, a new key created on that page needs only a name. The resulting key returns the events of every organization in the tenant.